The `/standup` skill of Anthropic's Engineering plugin has a standalone mode, which its definition labels "always works". No connectors (links to outside tools such as source control or a project tracker) are needed for it. The user says what they worked on, and the skill directs Claude to structure that account as a daily standup in yesterday / today / blockers format, keeping it concise and action-oriented. The plugin is published in the knowledge-work-plugins repository on GitHub.